A retailer's IT group built a dashboard that lists every plugin in the company. The developer mapped each status and type to a fixed list of allowed words and throws an exception on anything else. He wonders whether that strictness will break the nightly sync someday.

It can. In the Plugins API for Claude Enterprise organizations, every string value might gain new values at any time. That includes component types, `reach`, scan fields, a marketplace's `source`, and error codes. A client that accepts only a closed list would fail on a valid response.

The dashboard should treat an unrecognized value as it would any unknown string. In practice, he can store these fields as plain strings, add a default branch wherever the code switches on them, and display the raw value. For an unfamiliar `error_code` in an error response, the client handles it the way it handles that response's HTTP status.